**Invalid ID or unknown ID: which status the Claude Tag API sends**

Suppose a request to the beta Claude Tag API (Claude Enterprise only) names a credential with a valid ID, but the Bundle in the path isn't the one holding it. The answer is `404`, and a domain entry in the same position gets the same status. A valid channel or workspace ID that isn't among the organization's own also yields `404`. When the value doesn't qualify as an identifier of the expected kind at all, the status is `400`.